Twenty minutes of protein-folding simulation vanished when a biology lab's agent hit a brief API overload. The agent, written in Python for `claude-opus-5-5`, lets Claude discuss earlier runs while a simulation works, and its loop has a `finally` block that cancels any unfinished job on exit.

The agent relies on async tools on the Claude Messages API, where the application answers a slow call with a `tool_result` marked `status: "running"` and delivers the real result later. The application itself runs that work, so the work depends on the loop staying alive. With the SDK's default of 2 retries, a short overload can end the loop within seconds, and the `finally` block then stops the work that is still running. The remedy is to raise the client's retries, for example to `max_retries=10`, so that the loop outlasts a short overload.